**The Compliance API limit is described as "per parent organization." We only use Claude Console and sit under no parent at all, so I figured the cap doesn't touch us?**

The cap still applies. A standalone Claude Console organization has no parent organization, so the budget of 600 requests per minute attaches to the organization itself.

All of that organization's Admin API keys share the one budget. With three Admin API keys calling `/v1/compliance/*`, you have 600 requests per minute in total, not 600 for each key. Once the combined count passes 600 in a 1-minute window, you get a 429 Too Many Requests, and the client should wait the seconds given in `retry-after` before it retries. Your Anthropic representative is the contact if you need a higher limit.